An OpenSSF criticality score of 0.4 or higher on any one repo is the threshold Anthropic uses to identify critical infrastructure among open-source projects. A person who maintains such a repo is invited to apply for 6 months of Claude Max 20x at no charge, an offer Anthropic makes through its Claude for Open Source Program.